Ibrahim administers identity for a logistics company. Some of its agents should call Model Context Protocol (MCP) servers as themselves, and others should call on behalf of an employee. Before building his own scheme, he wants to know which standards MCP is leaning toward.

The MCP roadmap of 2026-11-16 assigns "agent identity and delegation" to the Agent Identity Working Group, which is still forming. The goal is an opinionated way for agents to reach MCP servers through their own identity or one delegated by a user. The work focuses on three pieces:

- Workload Identity Federation
- the Identity Assertion JWT Authorization Grant (ID-JAG), which Enterprise-Managed Authorization uses
- RFC 8693 token exchange

It is coordinated with the IETF OAuth and WIMSE working groups. These are the standards Ibrahim should read up on, remembering that the roadmap states plans that may shift or be deferred.